Basic summarization, in the Claude Cookbook guide "Summarization with Claude", means sending a document to `claude-sonnet-5-5` with the short instruction "Summarize the following text in bullet points. Focus on the main ideas and key details:". The approach returns a simple summary. Its stated limitation is that it may not capture all the nuances needed for legal or financial documents, and the guide treats it as a starting point to be improved with more advanced techniques.